**Runbook: operating a nightly Go worker that waits on a Claude message batch**

This runbook is for whoever watches a scheduled worker that submits requests through the Message Batches API on Claude Platform (asynchronous processing of Messages API requests) using the Go SDK.

**What the worker does while waiting.** After submission, it polls the batch once a minute:

```go
for {
    batch, err = client.Messages.Batches.Get(ctx, batch.ID, anthropic.MessageBatchGetParams{})
    if err != nil {
        log.Fatal(err)
    }
    if batch.ProcessingStatus == anthropic.MessageBatchProcessingStatusEnded {
        break
    }
    fmt.Println("processing:", batch.RequestCounts.Processing)
    time.Sleep(60 * time.Second)
}
```

The logged number is the count of requests still processing. The loop exits only when the status reaches `anthropic.MessageBatchProcessingStatusEnded`.

**The batch has been running for three hours.** That is longer than typical and still within limits. Most batches complete within 1 hour, while the maximum is 24 hours. Any timeout around the worker should be set with the 24-hour figure in mind.

**The worker crashed during polling.** Look up the stored batch ID and resume the loop with it. Results remain available for 29 days after the batch was created, so a restart the next morning still has ample time to collect them.

**Someone wants output from a batch created five weeks ago.** Thirty-five days is past the 29-day availability period, so check the copy the worker saved.

**When editing the worker.** Leave the empty `anthropic.MessageBatchGetParams{}` argument in place. Every method on `client.Messages.Batches` takes its params struct after the batch ID, empty or not.